Changing the tax number on an existing Claude Team plan goes through the payment method. From Billing Settings, a person opens the payment update form, types the new or corrected Tax or VAT ID into its field, and saves. Completed invoices are not altered by this. The control that opens the form sits beside the payment method and is labeled "Update".